**How to check a draft's wording against the brand-review skill's language guidance**

The brand-review skill in Anthropic's marketing plugin (knowledge-work-plugins repository) includes guidance on inclusive language and on industry jargon. The steps below turn that guidance into a pass through a draft.

1. **Check pronouns.** Use gender-neutral language, and write they/them when the individual is unknown.
2. **Search for ableist terms.** The skill says to avoid ableist language, and its examples are "crazy", "blind spot" and "lame".
3. **Consider how people are described.** Use person-first language where it is appropriate.
4. **Find the idioms.** Culturally specific idioms that may not translate should be avoided.
5. **Replace "easy".** The skill prefers "simple" or "straightforward", on the grounds that what is easy varies by person.
6. **Sort the technical terms.** Decide which ones the audience understands with no explanation. Put the jargon that should always be defined or swapped for plain language on a list, and check the draft against it.
7. **Handle acronyms.** Specify which acronyms need spelling out on first use, then confirm that the draft does so.
8. **Catch terms with more than one reading.** Where a word means different things to different readers, record it in an audience-specific glossary.

Steps 1 to 5 come from the skill's inclusive language guidance, which states what to use and what to avoid. Steps 6 to 8 come from its jargon management guidance, which names the definitions and lists to draw up for a given audience.